Kofi, a hobbyist automating his greenhouse, has a new chat open in Claude.ai with his `get_current_datetime` function on the clipboard. He wants Claude to produce the definition that will let Claude call this function later, but he doesn't know how to word the request.

What he is asking for is a tool schema, the JSON specification that describes a function's arguments for tool calling. A suggested prompt for generating one is:

"Write a valid JSON schema spec for the purposes of tool calling for this function. Follow the best practices listed in the attached documentation."

The prompt refers to two things, and Kofi has to send both with it. "This function" is his tool function, which he pastes into the message box. "The attached documentation" is Anthropic's documentation on tool use, which he includes as context. The wording can vary, so something close to this works as well.